# Protocol versions and task capabilities in MCP

The Model Context Protocol (MCP) has two task designs: the experimental `tasks` feature of the `2025-11-25` release, and the Tasks extension of SEP-2663 (created 2026-04-27, Final status), identified as `io.modelcontextprotocol/tasks`. The extension lets a server answer `tools/call` with a task handle that the client polls for the eventual result. The two designs are not wire-compatible, so behavior depends on the negotiated protocol version together with the capability the client declared. There are four combinations.

**`2025-11-25` with legacy `tasks.*`.** The experimental rules govern, and the extension plays no part. The client asks for task augmentation on each request through the `task` parameter of `CallToolRequest`. The server works with `tasks/result`, `tasks/get`, `tasks/cancel` and, where supported, `tasks/list`.

**`2025-11-25` with `io.modelcontextprotocol/tasks`.** The extension has no definition under this version. Servers MUST NOT read the capability as switching tasks on, and requests run as though no task capability had been declared.

**`2026-06-30` with only legacy `tasks.*`.** Servers MUST regard such a client as not having declared the extension. A server that also supports the `2025-11-25` Tasks specification SHOULD keep allowing that client's `tasks/get` and `tasks/cancel` calls on tasks created through the legacy flow.

**`2026-06-30` with `io.modelcontextprotocol/tasks`.** This is the canonical pairing, and the extension's full task lifecycle applies.

In both mismatched combinations, the declared capability does not enable the extension. SEP-2663 records the design as accepted and omits later protocol changes, so the current MCP specification and its changelog hold the authoritative requirements.